**What should reset an idle timeout?**

Any event should, when streaming from Claude Opus 5.6. A timer that restarts only when visible content arrives could expire while the model is still reasoning. The stream isn't silent in that period: about once a second, for as long as the model thinks, the API sends an empty event of type `thinking_delta`.